**Parameters of a Claude Desktop SSH link**

An SSH link is a `claude://code/new` link that opens Claude Desktop's page for starting a Claude Code session on a remote host. It needs Desktop v2.110.0 or later and accepts four parameters:

- `ssh_host`: the host to connect to, written as `host` or `user@host`
- `ssh_port`: a port number from 1 to 65535
- `ssh_folder`: a folder on the remote machine
- `q`: URL-encoded text for the prompt box

Of the four, `ssh_host` is the only required one.